A knowledge manager at a retail chain tried to clear many old files from a Claude project at once, and the request failed. When the administrator counts the per-document log entries afterwards, there are fewer than the number of files she selected.

Claude's Compliance API flags this gap with the activity `claude_project_document_bulk_deletion_audit_truncated`. It is recorded when a bulk request to delete documents from a project failed with more documents requested than were individually recorded in the audit log.

```
GET /v1/compliance/activities?activity_types[]=claude_project_document_bulk_deletion_audit_truncated
```

The activity includes `claude_project_id` for the targeted project, `requested_count` for the total number of documents the request asked to delete, and `audited_count` for the documents that received an individual audit record. Subtracting `audited_count` from `requested_count` gives the number with no entry of their own.